**Test plan: proving that a bash tool timeout works in Python**

Before shipping an integration of Claude's bash tool (`bash_20250124`), test the path that rarely runs in development. Your application executes Claude's commands in one long-lived shell and detects the end of each command by a sentinel line printed after it. A command that never completes, for instance one waiting for input, never yields that line and blocks the session permanently unless a deadline intervenes.

The code under test follows. `session` wraps a bash process started with `start_new_session=True` and offers `execute_command` and `restart`.

```python
import concurrent.futures
import os
import signal


def execute_with_timeout(session, command, timeout=30):
    with concurrent.futures.ThreadPoolExecutor(max_workers=1) as pool:
        future = pool.submit(session.execute_command, command)
        try:
            return future.result(timeout=timeout)
        except concurrent.futures.TimeoutError:
            os.killpg(session.process.pid, signal.SIGKILL)
            session.restart()
            return f"Error: command did not finish within {timeout} seconds"
```

1. **Fast command.** Run `pwd`. The single worker thread finishes in time, and `future.result` hands back the output.
2. **Slow command.** Run `sleep 600` with `timeout=2`. Expect the string `Error: command did not finish within 2 seconds`.
3. **No survivors.** After test 2, confirm that neither the old shell nor the `sleep` process remains. `os.killpg` signals the whole process group, which covers the shell and each process the command started.
4. **Recovery.** Run `pwd` again. It should return, because `session.restart()` replaced the shell right after the kill.
5. **Reporting.** Check the next request to the Claude API. With the default 30-second deadline, its `user` message should carry a block that flags the call as failed:

```json
{
  "type": "tool_result",
  "tool_use_id": "toolu_01A09q90qw90lq917835lq9",
  "content": "Error: command did not finish within 30 seconds",
  "is_error": true
}
```